**Q: My understanding is that the Linkly connector lets Claude show where clicks come from, by country or device, as well as how they change over time. Is that right?**

Yes. The click analytics that Claude can read through the connector for Linkly, a link-management and analytics platform, come in three forms. The first is time-series data, which shows clicks over time. The second is breakdowns along three dimensions: country, device and referrer. The third is raw exports of click data. A user who wants a trend, a split by device and the underlying click data can get all three through the same connector, within that user's authenticated Linkly workspace.